**Keeping a chat or session tag value out of request logs**

A filter such as `tags[claude_apps][cost_code][]=CC-4410` writes `CC-4410` into the URL, where request logs can record it. To get the same figures without sending the value, group by the tag and read only the rows for that value:

```
group_by[]=tags.claude_apps[cost_code]
```

The request must stay within the grouping limits, and the key `cost_code` is still visible in the URL. This matches how project tags work in Claude Platform's Usage and Cost Analytics API (beta header `analytics-usage-cost-2026-08-24`): `claude_apps` tags on chats and sessions share their request log, key and value, and parent organization key rules.